While porting a plugin uploader from a legacy desktop tool, a developer at a sewing-pattern shop keeps the old header logic, which declares `charset=windows-1252`. Every upload now fails with `400`, though the archive is unchanged.

The error's `error.details.error_code` is `unsupported_charset`, and it concerns the header rather than the files. On an upload or a `validate_archive` request, the Plugins API for Claude Enterprise organizations accepts only three charsets in the `Content-Type` header: UTF-8, ISO-8859-1, and US-ASCII. Naming any other returns this error.

There are two fixes. The developer can send the request with no charset in `Content-Type`, or name one of the three accepted values. If the same header code also sends `validate_archive` requests, it needs the same correction there.